**Supported languages for Claude Code voice dictation**

Voice dictation in Claude Code supports 20 languages, each with a code usable in the `language` setting: Czech (`cs`), Danish (`da`), Dutch (`nl`), English (`en`), French (`fr`), German (`de`), Greek (`el`), Hindi (`hi`), Indonesian (`id`), Italian (`it`), Japanese (`ja`), Korean (`ko`), Norwegian (`no`), Polish (`pl`), Portuguese (`pt`), Russian (`ru`), Spanish (`es`), Swedish (`sv`), Turkish (`tr`), and Ukrainian (`uk`).